For tidiness, a developer at a radio-station playlist service wants the bot identity, the identity-provider registration and the access grant for one pipeline all to be called `playlist-sync`. She wonders whether the three will collide, and whether `playlist sync v2` would work later.

These are Workload Identity Federation (WIF) resources on Claude Platform: a service account, a federation issuer and a federation rule. Names must be unique within the organization for each resource type, so one of each can be named `playlist-sync`. A second rule with that name would not be allowed.

Names must also match `^[a-z0-9-]+$` and be 1 to 255 characters long. Only lowercase letters, digits and hyphens fit, so `playlist sync v2` fails because of its spaces. `playlist-sync-v2` is valid, in the same style as `gha-deploy`.